Forced tool use through `tool_choice` type `any` or `tool` is rejected with a Claude API 400 on Claude Opus 5.5 and 5.6, Claude Sonnet 5.5 and 5.6, Claude Fable 5.1 and 5.2, and Claude Mythos 5.1 and 5.2. Requests to these models use the automatic type:

```json
{"tool_choice": {"type": "auto"}}
```

The prompt then names the tool that should be called, and `strict: true` gives arguments that are valid against the schema. Structured outputs are the other route.